# Troubleshooting Claude Tag routines

These entries cover routines, the standing jobs that Claude Tag runs from a Slack channel.

**Claude won't accept "every 15 minutes".** A scheduled job can't run more than once an hour, and Claude declines anything more frequent. Ask again with an hourly or longer interval.

**A job runs at an unexpected hour.** Schedules run in UTC. Check whether the setup message named a timezone, and use wording like "every Friday at 3pm Eastern" in each routine message.

**Results appear at the channel's top level, not in my thread.** A routine created inside a thread usually reports back to that thread on every run. When its results move to the top level, disable the routine and create it again from the thread where you want them. Ask Claude during setup to report back in that thread.

**The top-level post is only a brief announcement.** That is the usual pattern for a routine created at the top level of a channel. Claude posts a short message for each run and does the work in the thread beneath it, so open that thread.

**I can't get a routine to fire on every new pull request.** Slack setup doesn't support routines triggered by such repository events. Claude Tag reacts to GitHub events in one way only, a subscription to a single pull request, which wakes on activity like a comment, a failed check, or a merge. Subscribe to the pull request you care about:

```text
@Claude subscribe to PR #482 in acme/data-pipeline. Post here when CI finishes, a review lands, or it merges, and tag me if anything failed.
```